A florist's order chat, built on Claude Managed Agents, appears to send twice whenever a customer asks about bouquet stock. The developer suspects a double-click bug and starts writing a guard against repeat submissions.

The OpenTelemetry trace has a simpler explanation. The application sends the customer's message to the session by calling `sessions.events.send`. The Anthropic SDK's session tool runner lists and streams the session's events, runs custom tools such as the stock check, and sends each result with the same `sessions.events.send` call.

One chat request that uses a custom tool therefore shows two `anthropic.sessions.events.send` requests: the first carries the customer's message, and the second carries the tool result. The runner's listing and streaming appear as `anthropic.sessions.events.list` and `anthropic.sessions.events.stream`. The client spans for these requests need SDK tracing.